For a chess-coaching site, a developer wrote a helper that guesses how hard each position is and assigns the model a fixed number of reasoning tokens. Moving to Claude Opus 5.6, she wonders where that number goes, and whether reasoning can be switched off for easy questions.

Her helper was built around extended thinking, the manual `budget_tokens` mode on earlier Claude models. Claude Opus 5.6 (`claude-opus-5-6`) uses adaptive thinking, in which the model decides how much to think. On this model adaptive thinking is always on, so there is no off state to select.

The control she has is the effort parameter, which steers how deep the thinking goes. If she leaves it unset on the Claude API, Claude Opus 5.6 uses `medium`. Her helper can therefore choose an effort setting per position and drop the token counts.